**Before and after: shrinking a log-search agent's tools (Claude Managed Agents beta, Python)**

A team runs an agent that only searches log files in its sandbox. Before the change, its agent toolset had no restrictions, so every built-in tool was on. After the change, the toolset starts from nothing and names two tools:

```python
tools = [
    {
        "type": "agent_toolset_20260401",
        "default_config": {
            "enabled": False,
            "permission_policy": {"type": "always_ask"},
        },
        "configs": [
            {"name": "read", "enabled": True,
             "permission_policy": {"type": "always_allow"}},
            {"name": "grep", "enabled": True,
             "permission_policy": {"type": "always_allow"}},
        ],
    },
]
```

`"enabled": False` in `default_config` (java, php: `defaultConfig`; csharp, go: `DefaultConfig`) turns off whatever `configs` does not enable. Each entry in `configs` carries a name, `"enabled": True` and its own policy. The `always_ask` default covers future edits: a tool that someone enables later without a policy waits for approval.

**What the array must contain.** An agent update does not merge. It replaces the whole `tools` array (csharp, go: `Tools`), so any custom tool or MCP toolset the agent should keep has to be sent beside the entry above. The same replacement rule applies when you update the tools of an existing session.

**Where the old tools survive.** The agent update reaches new sessions only.

| Place | Why it still has the old tools | Action |
| --- | --- | --- |
| Deployments | Each pins an agent version | Point each one at the new version |
| Agents that list this one in `predefined_agents` of `subagents` or `workflows` | They keep the version they pinned | Update those agents |
| Existing sessions | The agent update does not reach them | Update each session's tools while it is `idle` |